# Timeline of a Zoom Video SDK Session in Vue 3

This sequence follows `components/VideoSession.vue`, the Vue 3 example in the Framework Integrations guide of the Zoom plugin (anthropics/knowledge-work-plugins, `partner-built/zoom-plugin`). The client, the media stream and the video container element are Vue refs, so the code reaches them through `.value`.

**1. The component mounts.** Inside `onMounted`, the client is created, initialized and given its event listeners.

```typescript
const zmClient = ZoomVideo.createClient();
await zmClient.init('en-US', 'Global', { patchJsMedia: true });
client.value = zmClient;
```

**2. The user clicks Join Session.** The join call completes first. After it, the media stream is fetched, the joined flag is set and `updateParticipants()` refreshes the participants list.

```typescript
await client.value.join(props.topic, props.signature, props.userName);
stream.value = client.value.getMediaStream();
isJoined.value = true;
updateParticipants();
```

**3. The user clicks Start Video.** The handler awaits `stream.value.startVideo()`, reads the local `userId` from `client.value.getCurrentUserInfo()`, passes it to `attachVideo` with `VideoQuality.Video_360P` and appends the returned element to the container.

**4. A peer's video changes state.** The `peer-video-state-change` event delivers an `action` and a `userId`. An action of `'Start'` leads to `attachVideo(payload.userId, VideoQuality.Video_360P)`, and the resulting element is appended to the container. Any other action leads to `detachVideo(payload.userId)`.

**5. The user clicks Toggle Mute.** The current state comes from `stream.value.isAudioMuted()`. A muted user gets `unmuteAudio()`, and an unmuted user gets `muteAudio()`.

**6. The component unmounts.** If a client exists, `onUnmounted` leaves the session before destroying the client.

```typescript
await client.value.leave();
ZoomVideo.destroyClient();
```